`daily-production-report`, the skill in Anthropic's claude-for-manufacturing plugin that consumes downtime records, has a defined behavior for the case where no such records exist at all. Under the plugin's downtime record contract it degrades: it still produces the report and says that downtime data was not available. The contract adds, in bold, "Never render an empty section", because a blank downtime section reads as though there had been no downtime.